What does the test script actually have to write to disk? A hobbyist who built a crossword-clue generator on the Claude API asks this while scripting a first quality check, before altering any prompt.

In an eval built with `/claude-api build-eval`, that script is the runner: it sends each input case through the app and grades the output. Of the files the report builder reads for each variant, two are the runner's job:

- `results.jsonl`, which holds per-case scores, performance figures and tags.
- `traces/<id>_rep<k>.json`, which holds the full transcript of each case.

The hobbyist is measuring only the unchanged app, so both go in a directory named exactly `baseline`, and the per-variant work ends there. Files that explain a change, such as `change.md` and `change.patch`, become relevant when a `v1/` directory is added. Attempts that fail before producing a scorable output are logged separately in `errors.jsonl`.